**Confirming that a requested tool was actually called**

A travel app on Claude Opus 5.6 wants its London forecasts to come from its own `get_weather` tool, and that model returns a 400 error for forced tool use. The app can name the tool in the question itself and keep `tool_choice` set to `auto`. A plain answer with no call remains possible, so the app shouldn't assume success: it inspects each Messages API response for a `tool_use` block. The technique is simply asking for the tool in a `user` message, for example by appending `Use the get_weather tool in your response.`